**Q: All our code lives on development servers. Can I stop people from starting Code sessions on their own laptops in Claude Desktop on 3P?**

Yes, the `disableDesktopLocalSessions` setting turns off local Code sessions in Claude Desktop on third-party (3P). It is useful alongside SSH remote sessions, where the Claude Code engine runs on a host that the user reaches over SSH, and every file read, edit, shell command, and git operation happens on that host. Remote sessions are off until you allow hosts, so set `sshHostAllowlist` too, listing only hosts that you trust. For example, in Claude Desktop's Linux configuration file, `/etc/claude-desktop/managed-settings.json`:

```json
{
  "sshHostAllowlist": ["*.dev.example.com"]
}
```

SSH remote sessions on 3P require Claude Desktop 1.40609.0 or later.